`RUNBOOK.md` is the single file listed under the "Operations" heading of the `zoom-video-sdk-android` skill, which belongs to the partner-built Zoom plugin in Anthropic's `knowledge-work-plugins` repository on GitHub. The skill describes the runbook as a "5-minute preflight and debugging checklist." It is listed separately from the skill's nine "Start Here" files on the Zoom Video SDK for Android native apps.